**Our infra team prefers federated credentials to static keys. Can the proxy behind our iOS app's Claude calls use those?**

Yes. With the `.proxied` mode of Claude for Foundation Models (a Swift package, in beta for Apple's OS 27 betas), your relay may attach either a Workload Identity Federation access token or a Developer API key. Both go in as `Authorization: Bearer <credential>`, added server-side, so no key ships in the app.

The relay listens at the `baseURL` given to `ClaudeLanguageModel`, receives standard Messages API requests, and forwards them to `https://api.anthropic.com`. The `headers` that the app supplies arrive on every request, which lets the relay authorize callers. Pass `[:]` when it needs none:

```swift
ClaudeLanguageModel(
  name: .sonnet5,
  auth: .proxied(headers: [:]),
  baseURL: URL(string: "https://api.example.com/claude")!
)
```